**Q: What can a Zoom app call with the `user:read` scope?**

An OAuth scope is a named permission tied to a set of APIs. The Zoom plugin for Claude in the GitHub repository anthropics/knowledge-work-plugins has a reference of Zoom's classic scopes, at `partner-built/zoom-plugin/skills/oauth/references/classic-scopes.md`. It describes `user:read` as "View your user information" and associates 15 APIs with it:

- Get a user, List users, Get user summary
- Get user settings, Get user permissions
- Get a user presence status, Get a user's token
- Check a user email, Check a user's PM room
- List user assistants, List user schedulers
- List a user's collaboration devices, Get collaboration device detail
- Get meeting summary templates, Get Meeting Template detail

None of the 15 creates, updates or deletes anything.